**We call Managed Agents from three places: the Claude API directly, AWS and Google Cloud. I figured each would need its own beta flag and API version for retrieving an agent. Is that right?**

The documented Get Agent calls use identical values on all three. For the Claude API, Claude Platform on AWS and Google Cloud (Anthropic managed), the request to retrieve an agent sends:

```bash
-H 'anthropic-version: 2026-10-21' \
-H 'anthropic-beta: managed-agents-2026-04-01'
```

What changes is the URL and the authentication. The Claude API call sends your API key as a bearer token, the AWS call is signed with SigV4, and the Google Cloud call sends a bearer token from `gcloud auth application-default print-access-token`. Get Agent is a beta endpoint.